**Device or drug: how the two routes compare in the Clinical Trial Protocol skill**

The Clinical Trial Protocol skill, part of the Claude for Healthcare plugin in anthropics/healthcare, writes preliminary trial protocols for two kinds of intervention. Whether a study concerns a device or a drug is recorded at the very start. Step 0 of the workflow, Initialize, gathers intervention information such as device or drug and the indication, and stores it in `intervention_metadata.json`. Step 1, Research, then searches ClinicalTrials.gov and looks for FDA guidance, saving its findings as `01_clinical_research_summary.json`.

The two routes differ as follows.

| | Medical device | Drug |
|---|---|---|
| Regulatory pathway supported | IDE | IND |
| Terminology in the protocol | Appropriate to the device pathway | Appropriate to the drug pathway |
| Required FDA Pre-Submission meeting | Q-Submission | Pre-IND |

The last row describes an obligation of the study team. The skill's README requires an FDA Pre-Submission meeting before any clinical study proceeds, and the form of that meeting depends on the intervention.

The meeting is one of five prerequisites, and the other four are listed without any distinction between devices and drugs:

- A biostatistician reviews the protocol and validates the sample size.
- An institutional review board (IRB) reviews and approves the study.
- A clinical expert and a regulatory consultant are engaged.
- The protocol and the informed consent receive legal review.

A team studying a device therefore works on the IDE pathway and holds a Q-Submission meeting, while a team studying a drug works on the IND pathway and holds a Pre-IND meeting.